**Efficient access to documents and tabular data**

Efficient access is a way to reduce input on the Claude API by supplying only the data a task needs. For a long document, it means a tool that returns the page or the fields required, which keeps the rest of the document out of the context. For tabular data, code execution lets the model query a file in a sandbox. Either way, the model has less to read than if the full content were placed inline.